Before an eval of a Claude app can report anything, each input's output needs a verdict, either a score or a pass/fail. Deciding how to reach it begins with a question: is the output space constrained, as with JSON that must validate against a schema, or open-ended, as with prose that can be phrased many valid ways? The answer determines which procedure fits, and that procedure is the eval's grading method.